# Why Agent Cost Grows Quadratically on the Claude API

An agentic task on the Claude API is a loop of requests, and each request carries the whole conversation so far. The system prompt goes out again, the tool definitions go out again, and so does every earlier turn. In a task that runs for 40 turns, the first turn is transmitted 40 times.

This pattern determines the shape of the bill. Late turns are larger than early ones because they contain all that came before them, so the total input is a sum of steadily growing requests. The cost of the task therefore rises with roughly the square of the number of turns. By that approximation, a loop that runs twice as long costs about four times as much, rather than twice as much.

Prompt caching is the feature that addresses this growth, and it helps to be exact about what it changes. With caching enabled, the conversation is still resent on every turn. What changes is the price: content that is already in the cache is billed at the cache-read rate instead of the base input rate. The cache-read rate is a small fraction of the base input price. Its value depends on the model in use, so one figure cannot be carried from one Claude model to another.

Since the repeated history is what drives the cost of a long loop, and caching lowers its price without reducing output quality, prompt caching is the first cost lever to apply to Claude API spend. It is also a permanent one: it remains on while every later optimization is tried.